**MCP binary content handling in Claude Code 2.1.69**

MCP binary content handling was improved in Claude Code 2.1.69. Tools that return PDFs, Office documents or audio now have their decoded bytes saved to disk with the correct file extension, instead of raw base64 being dumped into the conversation context. WebFetch also saves binary responses alongside its summary.